Tomás maintains a tutoring assistant. He runs a length check whenever the assistant calls a tool, and he wants the same check when it reads lesson files, when it asks the student for input, when the model produces a completion, and during his own grading step, which is not part of any protocol.

The Model Context Protocol (MCP) Interceptors Working Group plans for that range. Interceptors are components that validate or transform agent context, and the group's charter of 2026-04-21 plans lifecycle event hooks for five MCP operations: tool calls, resource reads, prompt gets, sampling, and elicitation. The hooks are to be extensible to non-MCP context operations, namely LLM completions and custom application-specific workflows. Tomás's grading step falls under the custom workflows. These hooks were planned specification work, and SEP-1763 was in Draft on the charter's date.